An engineering manager gets a note from legal that says "add oversight" to her automated email feature. She cannot tell what to build, who is responsible, or when it is due.

The aia-generation skill is written to avoid that note. It drafts AI impact assessments as part of the ai-governance-legal plugin in Anthropic's claude-for-legal repository, and its handoff to product and engineering is a conditions list with owners and deadlines.

The skill contrasts the vague "add oversight" with a concrete condition: "add a human review step before any automated email is sent, owner: [product lead], before launch." That wording supplies the action, a slot for the named owner, and the deadline. The manager can assign it to a person and check before launch whether it has been done.